Omar maintains three repositories with different needs. One should keep human sign-offs after a minor push, one should keep an automated answer, and one should start over.

The `reuse` key on a rule in the Claude Approvals policy file, `.claude/approvals.yml`, takes four forms:

* `seats: <condition>` can keep people's approvals.
* `<classifier>: <condition>` can keep that classifier's earlier answer.
* `reuse: <condition>` can keep people's approvals, plus earlier answers from the classifiers that the rule reads or lists under `advisory`.
* `false` keeps nothing once a push changes one of the rule's files, with exceptions. For example, an approval can still count if the diff returns to the version that it was given on.

```yaml
    reuse:
      claude/code_review: "claude/diff <= same_intent"
```

An override changes a rule while its own `if` is true. Inside one, `reuse: unset` removes the rule's `reuse` value.